A `user.message` is how work reaches a Claude Managed Agents agent (beta) that has dynamic workflows enabled. The developer describes the job in that message, and the agent then writes the workflow and decides whether to start a run, meaning one execution of the workflow with its own agents. The API has no call that starts a run directly. A user who wants a run can say so in the text of a `user.message`.